**Which Managed Agents event has the agent's words?**

A script that saves everything an agent wrote during a Claude Managed Agents session needs the event that carries text output, and that event is `agent.message`. The same script may also see a second event type whenever the agent is reasoning. That one, `agent.thinking`, only reports progress. It comes without the thinking content, so it cannot be used to build a record of the agent's reasoning.